**Q: I review our AWS organization policies. How broad is the `aws:PrincipalAccount` exemption for Anthropic's EFS storage access, and can we scope it down?**

It is account-wide. Adding `"aws:PrincipalAccount": "804820989669"` to the Deny statement of your resource control policy (RCP) exempts every principal in Anthropic's AWS account, for every action and every resource that the statement covers.

A tighter exception should be sufficient for customer-owned storage on Amazon S3, the Enterprise Frontier Safeguards (EFS, in beta) feature that stores Sealed Safety Data in your bucket. So far, however, Anthropic has seen the Claude Console's **Test setup** check pass only with the account-wide version. If you write a narrower one, run **Test setup** afterward. It shows several failed checks when a policy blocks Anthropic.